**True or false: four claims about Claude API changes in February 2026**

**Claim 1: "Code execution became free for everyone on February 17, 2026."**
False. Code execution on the Claude API became free on that date when used with web search or web fetch. Standalone use has its own pricing. The pairing fits dynamic filtering, which web search and web fetch gained the same day. Dynamic filtering uses code execution to filter results before they reach the context window, improving performance and reducing token cost.

**Claim 2: "Any account could turn on fast mode when it launched."**
False. Fast mode launched on February 7, 2026 as a research preview for Claude Opus 4.6, and access at launch was through a waitlist. It delivered significantly faster output token generation through the `speed` parameter, up to 2.5x as fast, and it carried premium pricing.

**Claim 3: "A developer can specify where model inference runs."**
True. Data residency controls, introduced on February 5, 2026, added the `inference_geo` parameter for this purpose. The price condition matters: US-only inference was offered at 1.1x pricing for models released after February 1, 2026. Claude Opus 4.6 (released February 5, 2026) and Claude Sonnet 4.6 (released February 17, 2026) both came after that cutoff.

**Claim 4: "Fine-grained tool streaming lost its beta header on the Claude API only."**
False. As of February 5, 2026, fine-grained tool streaming no longer required a beta header on any model or platform.